**We use Claude Code with cloud providers whose model IDs look nothing like Anthropic's. Will each one trigger the unrecognized model message?**

Not when Claude Code can resolve the ID to a model it recognizes. It writes no `[claude-code:unrecognized_model]` line for provider IDs such as these:

- Amazon Bedrock `us.anthropic.claude-...` IDs
- Google Cloud's Agent Platform IDs with an `@` version suffix
- Microsoft Foundry deployment names that contain a Claude model ID

For an Amazon Bedrock application inference profile ARN, Claude Code checks the model behind the ARN, not the ARN string itself. Be careful about reading silence as success here: Claude Code also writes no line for an ARN it can't resolve, so a mistyped ARN doesn't produce this notice.